To keep large documents from overwhelming a conversation, results can be delivered out of band by way of a short-lived download link, after the work has been submitted as an asynchronous job. That is the design of Unstructured Transform, a Claude marketplace document plugin. The claim that even large documents never overwhelm the conversation comes from its own listing on claude.com.